**Q: We have to be able to audit who was authorized to use which MCP server, and staff are tired of clicking through an authorization screen for each service. Can one approach cover both?**

It can. The Enterprise-Managed Authorization extension for the Model Context Protocol (MCP) suits both needs. It is meant for organizations whose compliance requirements call for an auditable authorization trail covering all MCP server access. It is also meant for organizations that want a simpler employee experience, where people reach MCP tools with their existing corporate single sign-on (SSO) credentials and skip per-service authorization flows.

Both benefits come from the same design. Your identity provider (IdP), the system behind corporate logins, becomes the central authority that grants or denies MCP server access, replacing the arrangement in which each employee authorizes each server independently.